`result_code` on the `mcp_server_managed_auth_issuer_registered` activity of the Claude Compliance API (GET `/v1/compliance/activities`) is not a closed list. The activity records an administrator asking an MCP server's authorization server to trust an identity issuer, and new codes for how that request ended may be added over time. Treat an unrecognized `result_code` according to the activity's `outcome`, which is "success", "refused" or "unconfirmed".